Copies of API requests and responses stay in place even if you reconfigure a workspace or organization afterward. Workspaces set to retain data, whether in your bucket or in Anthropic-managed storage, may keep such copies once the organization has access to Enterprise Frontier Safeguards (beta, Claude Platform). Unless Anthropic flags a copy for your review, your team can read it only by connecting **Safety Case and Transcript storage**.